A freelance developer, Noor, has a capable analysis command that newcomers open and abandon, because they can't picture what running it would produce.

The marketplace guide in the plugin-dev plugin's command-development skill recommends showcasing a Claude Code slash command with a compelling demonstration. Its illustration is a made-up `/analyze-code` command running a quick security audit, and the demo has three parts. First comes an invocation that is ready to try:

```
/analyze-code src/ --security
```

Second is a "What you'll get" list of benefits: security vulnerability detection, code quality metrics, performance bottleneck identification and actionable recommendations. Third is sample output, which in the example shows critical findings such as "SQL injection risk in users.js:45", then warnings, then numbered recommendations.

Noor can put those same three parts ahead of her command's implementation, using her own invocation, benefits and output.